An admin at a manufacturing firm removed the wrong gateway on Friday. On Monday, systems administrator Yusuf finds that Claude can't use it and assumes he has to rebuild the whole setup by hand.

He doesn't. In Claude Tag's **Federated agent access**, removing a gateway leaves its connection sitting in the bundle, where it simply stops working. To bring it back, Yusuf opens the **Gateways** section, clicks **Connect a gateway**, and types the same address as before, for example `https://gateway.example.com`. Registering that address restores the existing connection.

The bundle step that follows may look incomplete, because it lists only bundles the gateway isn't already in. The original bundle is absent from the choices for that reason: it still holds the connection.